**401 Unauthorized compared with 403 Forbidden**

`401 Unauthorized` and `403 Forbidden` are separate failures in the common-errors reference of the Zoom plugin, a partner-built plugin in Anthropic's knowledge-work-plugins repository. For the Zoom REST API, `401 Unauthorized` means authentication failed, commonly through an invalid or expired token or a missing `Authorization` header; the remedy is to refresh the access token and check the token format. `403 Forbidden` means permission was denied, commonly because scopes are missing, the user lacks permission or shared access was not granted; the remedy is to add the required scopes and check the user role.